"How Claude works in Word and Outlook" is one of the topics in Anthropic's on-demand webinar "How legal teams can get started with Claude." It covers a workflow in two steps. The first is reviewing counterparty paper, meaning a document from the other party, with tracked changes in Word. The second is drafting the reply in Outlook.